Before leaving her desk, Amara wants to make her terminal session reachable remotely and give it a name that she will recognize. She types the command followed by "billing fix" and is surprised when Claude receives those words as a message.

Claude Code 2.1.347 changed `/remote-control <message>` so that it turns Remote Control on and sends the message to Claude. Naming a session is done with `/rename`. The release also made `/remote-control off` turn Remote Control off.

Amara now uses the text after the command for a real request:

```
/remote-control run the billing tests
```

She names the session separately with `/rename`, and when she is back at her desk she ends remote access:

```
/remote-control off
```